On a company's own GitLab or Bitbucket server, the Claude Code `/ship` command may open nothing, or Claude may be unable to see checks and comments on the merge request or pull request. One explanation is that Claude Code can't use the server's web API yet, and the remedy is setting up the server from a terminal. The messages that point to this are `gh can't read a pull request from this checkout` and `Claude can't see checks or comments on`.